# Questions and answers about Claude async tools

**What problem do async tools solve?**
A slow tool, such as a long test run, normally leaves Claude unable to answer or do anything else until it finishes, and the user watches a spinner for minutes. With async tools on the Claude Messages API, the application replies to the tool call at once, Claude keeps working, and the tool's result follows when it's ready.

**Does Anthropic run the tool loop?**
Not on the Messages API, where the loop of handling tool calls and sending results belongs to the application. Async tools in Claude Managed Agents are the option for developers who want Anthropic to run it.

**Is the feature in beta?**
No. Its status is stable.

**Which models support it?**
The newest supported versions in each family are `claude-fable-5-2`, `claude-mythos-5-2`, `claude-opus-5-6`, `claude-sonnet-5-6`, and `claude-haiku-5-5`. Also supported are `claude-fable-5-1`, `claude-fable-5`, `claude-mythos-5-1`, `claude-mythos-5`, `claude-opus-5-5`, `claude-opus-5`, `claude-opus-4-8`, `claude-sonnet-5-5`, and `claude-sonnet-5`. The available set differs by platform. Claude Platform on AWS, for example, lists no Claude Mythos models for async tools.

**Do async tools work with zero data retention (ZDR)?**
They're ZDR eligible, with restrictions for Covered Models. When no message thread is involved, async tools store nothing extra.

**What changes on a message thread?**
Message threads aren't eligible for ZDR. The thread's own retention then governs the whole conversation, and that includes any tool calls that are still running.